**Q: My stdio MCP server keeps picking up variables from my shell when Claude Code starts it. How do I launch it with a cleaner environment?**

Set `CLAUDE_CODE_MCP_ALLOWLIST_ENV` to `1`. Without it, the stdio MCP servers that Claude Code spawns inherit your shell environment. With it, each one starts with only a safe baseline environment plus whatever is in that server's configured `env`.

```bash
export CLAUDE_CODE_MCP_ALLOWLIST_ENV=1
claude
```

Check your servers after turning this on. If one depends on a variable you export in your shell and that variable isn't part of the baseline, add it to the server's configured `env` so it still reaches the process. The setting concerns stdio servers specifically.